Endpoints, parameters and response fields of the Usage and Cost Analytics API (beta) are shared by Claude Console and Claude Enterprise organizations, so a single integration serves both. The credential is what changes: Console organizations send an Admin API credential, and Enterprise organizations send a key with the `read:analytics` scope. Chargeback by claude.ai project and project tag, which breaks down cost and token usage per project, is a use for Claude Enterprise organizations.